The SPIRE OIDC Discovery Provider is a standalone helper that links a SPIRE trust domain to standard OIDC. It publishes `/.well-known/openid-configuration` together with a JSON Web Key Set (JWKS) endpoint for the trust domain's JWT signing keys. While it runs, a JWT-SVID (a SPIFFE workload identity issued as a signed JSON Web Token) validates the way any other OIDC token does. Its discovery URL is what you register as a federation issuer in Anthropic's Workload Identity Federation for the Claude API.